# Decision guide: models and keys for the incident team in "Ship Your First Managed Agent"

Anthropic's "Ship Your First Managed Agent" workshop builds a multiagent setup on Claude Managed Agents: a coordinator with a roster of agents, each running as a thread. The coordinator is an incident commander and the roster holds an investigator. Together they work a fictional scenario of three pages, two root causes and a decoy of errors that fix themselves. The agents grep the 74,000 JSON lines of `app.log` in their sandbox, while `metrics.json`, `deploys.json` and `diffs/` arrive through custom tools whose handlers run on your machine.

**If you change nothing,** every agent runs on `claude-opus-5-5`.

**If the room shares one key's rate limit,** consider `claude-haiku-5-5` for the investigators. The README describes them as faster and cheaper. Set it in `.env`:

```
SRE_INVESTIGATOR_MODEL=claude-haiku-5-5
```

**If you want a different commander model,** use `SRE_COMMANDER_MODEL`. Each agent has its own model, so the two variables are independent.

**If the team should carry knowledge between sessions,** the workshop adds memory stores, which are persistent folders mounted into the session. Each one is either read-only or read-write.

**If you are the organiser handing out the key,** remember the README's warning that anyone holding a shared key can read or delete anything it can reach, even though each user's resources carry a personal handle in their names. Create the key in a workspace used only for the workshop, put a spend limit on it, and delete it when the workshop is over.